**Q: The Zoom Video SDK secret goes in the Android app so it can sign its own tokens, right?**

No. The Video SDK Android reference in the partner-built Zoom plugin, part of Anthropic's knowledge-work-plugins repository, lists `ZOOM_VIDEO_SDK_SECRET` as "Yes (server only)" in its Required column. You do need the secret, but it belongs on the server rather than in the Android app.

Its stated purpose is token/JWT signing, where JWT stands for JSON Web Token. You'll find the value in Zoom Marketplace under Video SDK app -> App Credentials. For the Android side, the reference lists a separate required variable, `VIDEO_SDK_TOKEN_ENDPOINT`, which is the URL the app uses to fetch a token.